**What the prefix of a Managed Agents event type means**

Four prefixes organize the events that Claude Managed Agents sends to a client: `agent.*`, `session.*`, `span.*` and `workflow_run.*`. Each type name uses dot notation, with the namespace before the dot and the action after it, as in `agent.tool_use` or `session.status_idle`. The `agent.*` group covers the agent's output and tool calls, and `session.*` covers session and thread state. The `span.*` group covers model inference and grader progress, while `workflow_run.*` covers workflow runs. The stream-only preview events `event_start` and `event_delta` are the one exception to this naming pattern.